A recruiter disliked a job-post draft that Claude wrote in a Slack thread and tapped a thumbs-down on it. She then typed her suggested changes below, and no reply came. She assumes something broke, but this is how Claude Tag, which is Claude working in Slack on Team and Enterprise plans, treats that emoji: reacting 👎 to one of its replies mutes that thread. Normally Claude Tag answers without a mention in a thread it's already in, and it stops once the thread has been quieted. A mention that carries a request brings it back, for example:

```
@Claude rewrite the draft with a shorter intro
```

If she wants a revision and not silence, she should write the feedback as a message instead of reacting 👎.